# Questions and answers: who may call a tool in the Claude API?

**What decides whether the model or sandboxed code calls a tool?**
The `allowed_callers` property does. It is an array on a tool definition that limits the permitted callers, and it is the setting behind programmatic tool calling, in which code running in the code execution sandbox calls your tools.

**What happens if I never set it?**
The tool behaves as though the array held `"direct"`, meaning the model can call it directly with a `tool_use` block.

**Which other value can the array hold?**
`"code_execution_20260120"` admits code that runs inside a `code_execution_20260120` or later sandbox. `"code_execution_20260521"` is accepted as an interchangeable spelling. The direct and sandbox values can appear in any combination.

**How do I steer a tool toward sandbox use only?**
Leave `"direct"` out:

```json
"allowed_callers": ["code_execution_20260120"]
```

This guides Claude to reach the tool only from within code execution. To see what happened on a particular call, read the `caller` field of the `tool_use` block in the response.

**Does every tool accept the property?**
No. `mcp_toolset` lacks it, and the wait tool (`wait_20261101`) returns a 400 error for it. The client toolsets `computer_toolset_20260801` and `browser_toolset_20260801` take only `["direct"]`.

**Can a strict tool be called from the sandbox?**
A user-defined tool with `strict: true` cannot name a code execution caller in `allowed_callers`. That is one of the two limits on combining tool properties. The other is that `defer_loading: true` and `cache_control` cannot share a tool definition.